# Code review: a session launcher for Claude Managed Agents (Python, beta)

The pull request adds a launcher that creates a session, which is an agent instance within an environment, and seeds it through `initial_events`, the array of events sent at creation. The author wants every run to use agent version 1 and wants to log the seeded text. A later change would add a `system.message` event and a `user.interrupt` event to the list.

```python
session = client.beta.sessions.create(
    agent=agent.id,
    environment_id=environment.id,
    initial_events=events,
)
print(session)  # log the seeded message
```

**Comment 1: the version isn't pinned.** A string ID selects the latest version. To fix the version, pass `agent={"type": "agent", "id": agent.id, "version": 1}`. The object form also allows new versions to be rolled out in stages.

**Comment 2: the log line won't show the message.** Seeded events are absent from the create response. Iterate `client.beta.sessions.events.list(session.id)`, keep events where `event.type == "user.message"`, and print the `text` blocks found in `event.content`.

**Comment 3: drop the planned event types.** Only `user.message` and `user.define_outcome` are accepted here. A scheduled deployment's `initial_events` takes `system.message`, but a session's does not. `user.interrupt` is refused because there is no turn to stop. The same goes for `user.tool_confirmation`, `user.tool_result` and `user.custom_tool_result`, which answer an agent turn that doesn't exist yet.

**Comment 4: bound the list.** Nothing limits the length of `events`. The maximum is 50, and processing follows list order, so the caller should build the list in the intended sequence.

**Comment 5: handle total failure.** One invalid event rejects the whole request and no session is created. The error path should not assume that a partial session exists.